"Fix the loop before the model" is one of the lessons in the Claude Cookbook on latency optimization for Claude API agents. The agent loop is the series of calls the agent makes to complete a task. Cutting round trips in that loop saves time without touching the model's reasoning, and it usually lowers cost too. Switching to a smaller model or lowering effort comes second, because either one trades some accuracy for its speed.